**Plan files showing up in `~/.claude/plans` despite a configured folder**

If Claude Code keeps writing plan-mode files to `~/.claude/plans` after you chose a different directory, check two things about your path. First, does it leave the project root, as `"../plans"` would? Second, on macOS, Linux or WSL, does the resolved path include a backslash, as `"docs\\plans"` does? Either one makes Claude Code use its default location instead of your `plansDirectory` value. Writing `"docs/plans"` avoids the backslash problem, and Windows accepts that form as well.

```json
{ "plansDirectory": "docs/plans" }
```